Moving a HubSpot lead to a different lifecycle stage, or marking it Unqualified, requires an explicit request from the business owner. Without that request, Claude is told to leave both alone while it scores and ranks leads. The rule comes from the approval gates of `lead-triage`, the skill in Anthropic's Small Business plugin that prioritizes inbound leads and answers questions such as "who should I call first."